A macOS user of Claude Code may want sandboxed commands to clone a git repository into the project, or to create a new repository there. Claude Code 2.1.346 added a setting that permits both actions. The permission covers repositories inside the project and applies when the setting is turned on. Its name is `sandbox.allowNewRepositories`.